A Reserved Font Name, in the SIL Open Font License v1.1, is any name specified as such after the copyright statement, and the license's preamble says derivative works may not use reserved names. In the THIRD_PARTY_NOTICES.md file of Anthropic's anthropics/skills repository, five font entries specify one. Erica One reserves "Erica One", Italiana reserves "Italiana", Libre Baskerville reserves "Libre Baskerville" and Lora reserves "Lora". IBM Plex Mono, copyright 2017 IBM Corp., reserves the shorter name "Plex".